A routine codebase and a critical one can get different depths of review from Claude within the same organization. In Code Review, the GitHub pull request review feature on Team and Enterprise plans, the routine repository might run at Quick, a lighter pass, and the critical one at Deep, the most thorough pass. An Owner or Claude Ship admin arranges this by overriding, for individual repositories, the single review level they chose for the organization.